An accounting firm's developer wants to give an existing agent session one extra capability, a lookup of invoice status, while keeping everything the agent can already do. Her first instinct is to send just the new item.

Doing so would drop the rest. In the Claude API's beta Managed Agents endpoint Update Session (`POST /v1/sessions/{session_id}`), `agent.tools` is a full replacement: the provided array becomes the session's new tool list. She has to send the existing tools together with the new one. Each entry can be a `BetaManagedAgentsAgentToolset20260401Params`, a `BetaManagedAgentsMCPToolsetParams` or a `BetaManagedAgentsCustomToolParams`.

Leaving `tools` out preserves the current list, and an empty array clears it:

```json
{
  "agent": {
    "tools": []
  }
}
```

The session must not be running, and it must have been created from an agent or deployment reference.